Sana from Workday, the connector that links Claude to Sana, comes with legal terms named in its Claude marketplace listing. Its use is subject to two agreements. One is the customer's Universal Main Subscription Agreement, abbreviated UMSA. The other is the End-User License Agreement, which is published at https://www.workday.com/en-us/legal/end-user-agreement.html.